A helper function in a tabletop campaign manager walks backward through every Claude request, looking for the final piece of content so that it can tag that piece for reuse. The function has grown several special cases, and its author would like to delete it.

Prompt caching in the Anthropic PHP SDK makes that possible, since the cache marker can be placed in two ways. The manual way sets a `cacheControl` key on one chosen block:

```php
system: [
    ['type' => 'text', 'text' => $worldLore, 'cacheControl' => ['type' => 'ephemeral']],
],
```

The automatic way passes `cacheControl:` as a top-level argument of `$client->messages->create(...)`, beside `model:` and `messages:`. The marker then lands on the last cacheable block with no searching in application code. That second option replaces the helper, while the first remains available when the author wants the marker specifically on the world lore.